**Q: I moved to a smaller Claude model because it's supposed to be faster, yet my jobs take about as long as before. How can that be?**

A faster model isn't automatically a faster task. A smaller Claude model usually does have a shorter time to first token (TTFT, the wait before the first token arrives) and a higher output speed. Those figures describe how quickly it starts and writes, not how much work it does to finish.

If the smaller model writes several times as many tokens, or needs more calls to complete the job, it can give the speed advantage back. Compare output tokens and calls per task for both models, and judge them by seconds per completed task on your eval.